Six stages, in the order assess, map, extract-rules, reimagine, transform and harden, make up a structured workflow for modernizing legacy codebases. Specialist review agents are used along with those stages. Both the workflow and the agents are features of Code Modernization, a plugin that the Claude marketplace on claude.com lists for software such as COBOL programs and monolith web apps.